A response that starts slowly or seems to hang behind a Claude apps gateway can mean the replica has reached its limit on concurrent upstream requests, which defaults to 256. The new request is held in the gateway until a slot opens. On a `provider: anthropic` upstream, too long a wait makes the request abandon that upstream, and the result is a 502 unless a later upstream handles it. The setting that determines how long is too long is `timeouts.upstream_ttfb_ms`.